**Am I right that Claude's Equity Research plugin can be asked to compare a company's reported results with consensus?**

You are right. Earnings Analysis is one of the four uses named in the Claude marketplace listing for the Equity Research plugin, and its example prompt makes exactly this comparison:

"Analyze AAPL earnings results vs consensus estimates and highlight key takeaways"

Two things are requested in that prompt. The first is an analysis that sets the company's earnings results against consensus estimates, and the second is a highlighting of the key takeaways. AAPL is the ticker that the Equity Research listing uses for this example.